**I usually develop on a remote box over SSH, and sometimes in WSL on my agency laptop. Can I point a Claude Desktop Code session at either one with Claude for Government?**

By default, Code sessions in Claude for Government run on the local workstation. SSH remote sessions are off, and they become available only if your agency allows specific hosts in Claude Code's managed settings on the device, so your remote machine would have to be one of those hosts. For Windows Subsystem for Linux (WSL), the default depends on how the laptop was provisioned: on Windows devices set up through device management, Code sessions inside a WSL distribution are off by default.